**Q: I configured an MCP server by hand in Claude Code, then installed a plugin that ships the same server. Will I end up with two connections and doubled tools?**

Claude Code 2.1.71 (March 7, 2026) improved deduplication for exactly this case. A plugin-provided MCP server that duplicates a manually configured server is skipped, which prevents duplicate connections and duplicate tool sets. The match is based on the two servers having the same command or URL, and the plugin's copy is the one that gets skipped.

If a plugin's server seems to be missing, open the plugin menu, where these suppressions are shown:

```
/plugin
```